**Computer use in the Claude Code CLI: what it is and who can use it**

Computer use is a Claude Code feature that lets Claude operate a Mac as a person would: it opens apps, clicks, types, and sees what is on the screen. Because the feature runs from the terminal session, writing code and trying it out happen in one conversation. Claude can write a Swift app, compile it, launch it, click every button, and take a screenshot of the result.

The feature is meant for work that needs a graphical user interface (GUI) and would otherwise send the developer out of the terminal to do it by hand. One case is building and validating native apps. Asked for a macOS menu bar app, Claude writes the Swift, compiles and launches it, and checks each control before the developer opens it. Visual debugging is another: told that a modal clips on small windows, Claude resizes the window, reproduces the bug, screenshots it, patches the CSS, and verifies the fix. Computer use also drives GUI-only tools, including design tools, hardware control panels, the iOS Simulator, and proprietary apps with no CLI or API.

In the CLI, the feature needs macOS 14 or later and an interactive session. The Desktop app offers computer use separately, on both macOS and Windows.

Availability depends on the plan. Pro, Max, and Ultra plans include computer use. For Team and Enterprise plans it is in public beta with two added conditions: Claude Code must be v2.1.336 or later, and an Owner must turn on computer use for the organization.